`handoffScript` is the support handoff snippet in the Zoom plugin's iOS JS bridge patterns, found in the virtual-agent skill of Anthropic's knowledge-work-plugins repository. It registers a listener for the `support_handoff` window event and posts the event's `detail`, converted to a JSON string, to a native message handler that is also named `support_handoff`.

```swift
let handoffScript = """
window.addEventListener('support_handoff', (e) => {
  window.webkit.messageHandlers.support_handoff.postMessage(JSON.stringify(e.detail));
});
"""
```